**Tearing down a stack requires a request for that stack**

Destroying infrastructure with Terraform, Pulumi or CDK depends on the user having asked for the specific stack, under a rule added in Claude Code 2.1.183. Unless that request was made, `terraform destroy`, `pulumi destroy` and `cdk destroy` are each blocked. The rule belongs to auto mode in Claude Code, Anthropic's agentic coding tool, and the changelog lists it under improved auto mode safety.